**Decision guide: which setting controls what around sec-default**

Administrators of Claude Code have three settings that bear on what the built-in `sec-default` mod holds against the plugins, or mods, that people install. The right one depends on the goal.

**To let installed plugins override deny rules**, and all else held with them, put this in managed settings, where only the literal `true` counts:

```json
{
  "pluginConfigs": {
    "cc-plugin-sec-default@builtin": {
      "options": { "allowModsToOverrideDenyRules": true }
    }
  }
}
```

**To control a person's classic hooks that answer permission asks**, use `allowManagedHooksOnly`. An ask that sec-default holds is still answered by whatever answers asks for that person, a classic `PermissionRequest` hook of theirs included. The hold also has no reach in a session where the mod is not seated.

**To control a mod that approves its own agent calls**, use `allowManagedModsOnly`. At `tool.judge`, the event fired where auto mode is about to ask its classifier, a person's plugin may allow its own `$.agent.call` and pass without a second run. Three cases are excluded: the call repeats one from the model or another plugin that was not allowed, it writes or names a settings file, or it writes a listed mod. An organization cannot override that allow with an `append` hook on `tool.judge`, but its hooks on `tool.check` and `tool.call` do hold.

**To control a mod that means harm**, the setting is again `allowManagedModsOnly`. What a mod does through its own effects opens no dialog and asks no classifier, so sec-default stops a person's mod from using such an effect to carry out a call the model sent before that call is allowed. That protection is best effort.